**Groups and users compared in the Zoom SCIM2 API**

The Zoom SCIM2 API manages two kinds of resource, groups and users. The SCIM2 reference in the Zoom Plugin, a Claude plugin in Anthropic's knowledge-work-plugins repository, lists the operations for both. Each operation has an operation ID, which is the name that identifies it in the listing.

| Action | Groups | Users |
|---|---|---|
| List | `GET /scim2/Groups` (`groupSCIM2List`) | `GET /scim2/Users` (`userSCIM2List`) |
| Create | `POST /scim2/Groups` (`groupScim2Create`) | `POST /scim2/Users` (`userScim2Create`) |
| Get one | `GET /scim2/Groups/{groupId}` (`groupSCIM2Get`) | `GET /scim2/Users/{userId}` (`userSCIM2Get`) |
| Update | `PATCH /scim2/Groups/{groupId}` (`groupSCIM2Update`) | `PUT /scim2/Users/{userId}` (`userSCIM2Update`) |
| Deactivate | none listed | `PATCH /scim2/Users/{userId}` (`userADSCIM2Deactivate`) |
| Delete | `DELETE /scim2/Groups/{groupId}` (`groupSCIM2Delete`) | `DELETE /scim2/Users/{userId}` (`userSCIM2Delete`) |

Four of the rows match. Listing uses GET on the collection path, creation uses POST on the collection path, and fetching or deleting a single resource uses GET or DELETE on the path that carries its ID.

Updating is where the two resources part. A group is changed with PATCH, whereas a user is changed with PUT. The user path accepts PATCH as well, but there it deactivates the user, so the same method has a different meaning on each resource.

The operation IDs also differ in capitalization. Both create operations are spelled with `Scim2` (`groupScim2Create` and `userScim2Create`), while all the others use `SCIM2` in capitals.